The four fields `model`, `system`, `name`, and `description` share replacement behavior in a Claude Managed Agents (beta) agent update: the value sent takes the place of the stored one. They differ in whether they can be emptied. Passing `null` (`None` in Python) clears `system`, the system prompt, or `description`. Every agent needs a `model` and a `name`, so those two can be swapped for new values but never cleared. This Python call clears the description:

```python
client.beta.agents.update(
    agent.id,
    version=agent.version,
    description=None,
)
```